**Opting in to MCP log messages, one request at a time**

Silence is the required behavior when a Model Context Protocol (MCP) client has not asked for logs: in protocol version `2026-07-28`, a server is forbidden (MUST NOT) from sending the log notification `notifications/message` for such a request. Asking is done per request, by adding a key to that request's `_meta` whose value names a log level. The key is `io.modelcontextprotocol/logLevel`:

```json
"_meta": {"io.modelcontextprotocol/logLevel": "debug"}
```

This opt-in belongs to MCP Logging, which version `2026-07-28` deprecates.